**A colleague mentioned Claude Mythos Preview. I assumed I could just sign up and try it like any new model, but I can't see how. What is it?**

Claude Mythos Preview wasn't announced as an open release. Anthropic announced it on April 7, 2026 as a gated research preview, and access is by invitation only. That explains why you found no ordinary sign-up route.

Its stated purpose is defensive cybersecurity work, and it is offered as part of Project Glasswing. Information on both Claude Mythos Preview and Project Glasswing is at https://anthropic.com/glasswing.